**What happens if I never set tool_choice?**

*I pass `tools` in my Messages API request but leave out `tool_choice`. Is Claude forced to use one of them?*

No. In the Claude API, `tool_choice` is the request parameter that controls whether Claude calls tools, and when you omit it the default is `{"type": "auto"}`. Under `auto`, the decision belongs to Claude, and it is made again on every turn: Claude either calls one of the tools you supplied or answers directly without one. Supplying a tool makes it available without guaranteeing a call. Leaving the parameter out has the same effect as writing this in a Python SDK request:

```python
tool_choice={"type": "auto"}
```